Organization settings > Members is where the people on a Claude Team or Enterprise plan are managed, and Organization Admins have permission to work there. An Admin's access stops short of billing. The separate Organization settings > Billing page opens only for Owners and Primary Owners, so an Admin who can add and remove colleagues still cannot reach the organization's billing settings.